**Q: I'd like developers to see a short message when they sign in to our Claude apps gateway. Only our own people would see it, correct?**

The message is easy to add, but it isn't limited to your people. The optional top-level `login_notice` key in `gateway.yaml` sets a notice shown at sign-in, and anyone who can reach the Claude apps gateway can read it. Write it with that audience in mind:

```yaml
login_notice: This gateway is for Example Corp staff. For access questions, email it-help@example.com.
```

Who can reach the gateway depends on your setup. With both `access_control` lists (`allow_cidrs` and `deny_cidrs`) left empty, which is the default, the gateway serves any client address and only your network restricts access.